The audit in Anthropic's single-agent-loop-kit lists five things that do not earn a subagent a separate context. Ownership by a different team inside the company does not, since ownership moves to the skill and its eval. A persona does not, since one agent should have one voice. A long prompt does not, since a skill's body loads only when needed. Many tools do not, since tool search loads tool definitions on demand. Fixed steps do not, since they are a workflow, which is plain code. That last case gets `fold`: the fixed part goes inside a tool, and whatever needs judgment goes in a skill.